# Four managed settings keys for Claude Code in a HIPAA-ready organization

On Claude Enterprise plans, the HIPAA configuration is an organization setting for organizations that handle protected health information and have a Business Associate Agreement with Anthropic. Administrators can pair it with managed settings, which are Claude Code settings that the organization deploys. Anthropic recommends this sample as a starting point, and each organization decides what its own environment needs:

```json
{
  "forceLoginMethod": "claudeai",
  "forceLoginOrgUUID": "xxxxxxxx-xxxx-xxxx-xxxx-xxxxxxxxxxxx",
  "allowedProviders": ["anthropic"],
  "cleanupPeriodDays": 30
}
```

**`forceLoginMethod`.** The value `"claudeai"` sends developers to claude.ai sign-in instead of Claude Console.

**`forceLoginOrgUUID`.** This key holds the organization ID, which an Owner can copy from claude.ai admin settings at claude.ai/admin-settings/organization. Claude Code exits at startup when the claude.ai sign-in belongs to a different organization. A wrong value makes Claude Code exit at startup for every developer who signs in with a claude.ai account, so check it before deployment.

Either login key has a second effect. With `forceLoginMethod` or `forceLoginOrgUUID` set, Claude Code refuses sessions that authenticate with `ANTHROPIC_API_KEY`, `ANTHROPIC_AUTH_TOKEN`, or `apiKeyHelper`.

**`allowedProviders`.** When `["anthropic"]` is set in endpoint-managed settings (the ones deployed to computers), Claude Code v2.1.285 or later refuses to start on a cloud provider or a gateway. Setting it only in server-managed settings, where an Owner adds keys, leaves those sessions able to start.

**`cleanupPeriodDays`.** Use the number of days that the organization's records policy lets a computer keep session data. Every computer then deletes old session data after the same number of days. The HIPAA configuration places no limit on this key, so developers can raise it in their own settings unless it is set in managed settings. When it is set there, Claude Code ignores the developer's value.